**I passed `starting_at` to the Claude Code Analytics API expecting everything from that date onward, and got one day. Also, my session from ten minutes ago isn't showing. Bug?**

Neither is a bug. Despite its name, `starting_at` doesn't open a range in the Claude Code Analytics API (`/v1/organizations/usage_report/claude_code`, part of the Admin API on the Claude API). The data is aggregated daily, and this required parameter picks exactly one day, given as a UTC date in YYYY-MM-DD format such as `2025-09-08`. To cover a week, query each of the seven dates.

As for the missing session, metrics can take up to 1 hour to become available, a delay that keeps the data consistent.